**Expect a 400 by default, except in batches**

If a request resends thinking after its system prompt was rewritten and names no `prefix_mismatch_behavior` (the beta setting for choosing the outcome), rejection with a 400 error is the fixed result on part of the preserved thinking lineup. That group is Claude Opus 5.6, Claude Sonnet 5.6, Claude Fable 5.2, Claude Mythos 5.1, and Claude Mythos 5.2. Submit the same content as a batch item and no error comes back; the thinking blocks that failed the prefix check may be dropped instead. That carve-out belongs to the Message Batches API.